**How to audit the tools of a Claude Opus 4.1 agent by searching the repository**

Before pointing a Python Messages API agent at `claude-opus-5-6`, search its code for the strings below. Each match shows something to change or check.

1. **Search for `text_editor_`.** The text editor tool lets Claude work with text files through commands that your code handles. Claude Opus 5.6 takes one version only, `text_editor_20250728`, and its name must be `str_replace_based_edit_tool`. Change both values:

```python
# Before
tools = [{"type": "text_editor_20250124", "name": "str_replace_editor"}]

# After
tools = [{"type": "text_editor_20250728", "name": "str_replace_based_edit_tool"}]
```

2. **Search for `undo_edit`.** Delete any code that uses this text editor command.

3. **Search for `code_execution_20250522`.** If the agent declares this version of the code execution tool, consider moving to `code_execution_20260521`. This upgrade is a suggestion, unlike the text editor change.

4. **Search for `mcp_servers`.** This field lists the servers used by the MCP connector, which connects Claude to tools on MCP servers. Write down every server name. Claude Opus 5.6 returns a 400 error for some of them; `localhost:8080`, with its colon, is one. A short name such as `example-mcp`, limited to ASCII letters, digits, hyphens and underscores, can stay as it is.

5. **Test the names that remain in doubt.** For any name outside that pattern, send Claude Opus 5.6 a trial request that uses it. When the request fails, read the 400 error, which gives the naming rules that the replacement must follow.